**Two clicks that open an app to linking**

Selecting **Any Claude user** and then clicking **Save changes** on the **Settings** tab resolves one specific failure in the linked billing beta of Claude Platform OAuth: an app that nobody manages to link, with attempts coming back as `access_denied`. The sign of this problem is the word "only" displayed after the owning organization's name. The setting that holds that value is **Who can link**.